A marketing team that talks in Slack finds its messaging tool among the MCP servers included with Anthropic's marketing plugin, which lives in the GitHub repository anthropics/knowledge-work-plugins. A team on Microsoft Teams finds its tool named as the other option, not as an included server. Both products belong to the plugin's Chat category, which plugin files refer to as `~~chat`.